Many SaaS vendors train on data by default and offer an opt-out buried in an admin console, according to guidance Anthropic publishes for contract review. For that reason Claude checks whether the agreement states the default explicitly. It also tests the opt-out itself: does it reach every AI use, does it last through renewals and terms-of-service updates, and does it apply per user or per organization? This is the opt-out step in saas-msa-review, a skill of the commercial-legal plugin in the claude-for-legal repository.